**`BetaManagedAgentsErrorObject`**

`BetaManagedAgentsErrorObject` is a union of 12 error types in the beta Memories API for Claude Managed Agents memory stores. Nine are `BetaInvalidRequestErrorObject`, `BetaAuthenticationErrorObject`, `BetaBillingErrorObject`, `BetaPermissionErrorObject`, `BetaNotFoundErrorObject`, `BetaRateLimitErrorObject`, `BetaGatewayTimeoutErrorObject`, `BetaAPIErrorObject` and `BetaOverloadedErrorObject`. The other three are `BetaManagedAgentsMemoryPreconditionFailedErrorObject`, `BetaManagedAgentsMemoryPathConflictErrorObject` and `BetaManagedAgentsConflictErrorObject`. The last of these has two fields:

```
type: "conflict_error"
message: optional string
```